Adaptive thinking, in which Claude determines for each request whether and how much to think, has stable status on these platforms:

* Claude API
* Amazon Bedrock
* Amazon Bedrock (bedrock-runtime)
* Claude Platform on AWS
* Claude Models on Google Cloud (Anthropic managed)
* Claude Models on Google Cloud (Google managed)
* Microsoft Foundry

The feature is also eligible for zero data retention (ZDR), though restrictions apply to Covered Models.